**A conversation about an access dashboard for Claude Tag**

Priya had built a page showing which repositories Claude could reach in each Slack channel, fed by Get Bundle Repositories from the Claude Tag API (beta, header `experimental-claude-tag-2026-10-21`, Claude Enterprise only). Tomas looked it over.

**Tomas:** Where's your paging loop?

**Priya:** There isn't one. The call returns `repositories` and `read_only_repositories` together, unpaginated, each ordered by Unicode code point ignoring case.

**Tomas:** Yesterday's snapshot has `acme/portal`, and today's has `acme/customer-portal`. Did someone edit the Bundle?

**Priya:** Someone renamed the repository. Entries carry the name GitHub has when I ask, and renaming the organization changes them too.

**Tomas:** Then here's a subtler one. Anything writable appears in the write list alone. A person in claude.ai can grant a repository both kinds of access, and you'd see one row. Drop it from the write list only, and it surfaces as read-only. Both lists must be sent without it to remove both kinds.

**Priya:** I'll add a footnote. Is the read otherwise complete?

**Tomas:** No. It omits a personal account's repositories, and access through a GitHub Enterprise host that uses a port other than 443 or is set up twice. Either can be write access. It also omits disconnected GitHub organizations and repositories the GitHub App stopped reaching, and those can work and be listed again if they come back.

**Priya:** And I should combine Bundles per channel?

**Tomas:** Yes. If any of a session's Bundles grants write access, the session can write, whatever read-only grant sits elsewhere. Include the ones Claude Tag manages, like the channel's own Bundle. After a removal, a running session also still has what it copied.